**Document first, question second**

When assembling the `content` list of a Claude Messages API request that includes a PDF, lead with the file and write the instruction after it for best results. If that instruction singles out a page, as in "Describe the table on page 7," take the 7 from the PDF viewer's display. Numbers read from the viewer are called logical page numbers.